An elevator-maintenance company's dispatch tool moves mechanics between regional teams in Claude. Adding someone to "Night Shift Pilot", which an admin made by hand, succeeds. Adding the same person to "North Region", which arrived from the corporate directory, returns 400 every time.

The two teams are Claude Enterprise groups of different origin, shown in the `source_type` field. A group created in claude.ai organization settings or through the Admin API has `source_type: "direct"` and supports every group endpoint. A group provisioned by the identity provider has `source_type: "scim"`. The provider owns it, so the Admin API can read it but returns 400 for a rename, a delete or a membership change.

Retrying will not help, even with an Enterprise Admin API key that holds `write:rbac_groups`. The tool should read `source_type` first, edit only `direct` groups, and leave "North Region" to the identity provider.